**Which Documents Get Pulled: The Seven Criteria of the Internal-Investigation Skill**

The employment-legal plugin in Anthropic's claude-for-legal GitHub repository includes an internal-investigation skill, a shared framework for running a workplace investigation from intake to final memo. When an attorney supplies a batch of emails, records or files, the skill tells Claude to test each document against seven pull criteria. A document that meets any one of them is "surfaced," meaning it is added to the investigation log as an entry. The seventh criterion is the exception, as explained below.

The first three criteria look at people, timing and vocabulary:

1. The document names a party to the investigation: the complainant, the respondent, or a witness named in earlier log entries.
2. A party wrote or received it during the key conduct timeframe.
3. It contains keywords tied to the allegation type. These come from intake and prior log entries, and the list is updated as accounts introduce new terms.

The next three look at what the language reveals:

4. It holds an explicit or implicit admission, such as "I shouldn't have," "I know how this looks," "don't put this in writing," or "delete this."
5. It contradicts an account already in the log. Claude is to flag the specific contradiction and the entry it conflicts with.
6. It would be sensitive in litigation: discriminatory terms, threats, discussions of protected characteristics or activities, or financial irregularities matching the allegation pattern.

The seventh criterion concerns absence. If prior accounts mentioned a document type that has not yet appeared in the set, such as a meeting described in an interview with no calendar invite reviewed, the result is logged as an evidentiary gap and not as a surfaced document.

The criteria are deliberately tuned to pull slightly aggressively. The skill's stated reasoning is that surfacing a false positive is better than missing a significant item.